Each morning Omar, who schedules crews for a roofing business, starts his weather script in a terminal and pastes its output into a chat. He would prefer that Claude for Desktop start the program itself.

Since the script is a Node-based Model Context Protocol (MCP) server, an entry in Claude for Desktop's configuration file, `claude_desktop_config.json`, does that. On macOS or Linux the entry looks like this:

```json
{
  "mcpServers": {
    "weather": {
      "command": "node",
      "args": ["/ABSOLUTE/PATH/TO/PARENT/FOLDER/weather/build/index.js"]
    }
  }
}
```

The entry tells Claude for Desktop two things. An MCP server named "weather" exists, and it is launched by running `node /ABSOLUTE/PATH/TO/PARENT/FOLDER/weather/build/index.js`. Omar substitutes the absolute path of his own built `index.js`, saves the file and restarts Claude for Desktop.